**Claude just built an interactive figure from my spreadsheet and it looks great. Safe to assume it's right?**

Don't assume so. The Claude Academy course AI Fluency for Scientists (beta) warns that a first version of a figure Claude builds from data may have faults, for example a wrong label, missing points or a control that does nothing. The check it advises in lesson 33 is short: open the data file and compare three values in the figure with the data they came from. If something is off, tell Claude what you see and ask it to fix the figure.